**Offer letters and runbooks in Cowork**

Documenting a process, evaluating a vendor, tracking a change request, or creating a runbook falls under core business operations, and Anthropic's Cowork covers that work with its Operations plugin. Tasks that follow an employee's lifecycle, such as an offer letter, an onboarding plan, a performance review, or a compensation analysis, belong to a separate pre-built template in Cowork, the HR plugin.